Elena writes grant applications for a wildlife charity. A large application needs background research, a draft and a tidy set of supporting files, and she has a flight to catch in an hour. She asks whether the job stops when her laptop lid closes.

In Claude Cowork, Anthropic's product for handing tasks to Claude, the job keeps going after the laptop is closed. Cowork splits big projects into chunks that run together, so Claude can research and organize at the same time as it drafts. Elena comes back to work that is ready for her review. If she has a job that repeats, she can schedule it for any cadence, and it runs unattended, leaving a deck, spreadsheet or research for her return.